**Decision Guide: How Much Write Access to Give Claude in Close CRM**

The Close listing in the Claude marketplace connects Claude to Close CRM so that Claude can securely access a user's sales data and act on it. The link runs through the Close MCP (Model Context Protocol) server, which enables Claude to answer questions, summarize information and perform actions in Close. Writing data is optional, and the user chooses the level of write access during setup.

**Option 1: leave writing off.** Because writing is optional, a user does not have to allow it. Claude can read data such as leads, contacts, opportunities and activities, within the user's Close permissions. This fits a person who wants Claude to answer questions about opportunities or summarize activities and does not want it to write anything.

**Option 2: allow only safe writes.** The listing's example of a safe write is creating a lead. A user who wants Claude to add new leads, but not to edit or delete data, would pick this level.

**Option 3: allow full writes.** Editing and deleting are the listing's examples of full writes. This is the level for a user who wants Claude to change or remove data that is already in Close.

A short test separates the options. If the intended work involves only reading, no write access is needed. If it includes creating a lead, safe writes cover it. If it includes editing or deleting, it calls for full writes.